**Can the agent multitask during a twenty-minute job?**

*Hi! My Claude Managed Agents bot calls a custom tool that transcodes video, and it takes ages. Ideally the agent would draft the video description in the meantime. Possible? What does it cost me?*

It's possible if the session has async tools. In a session without them, the agent does nothing else until its tool calls have results, so the description waits for the transcode. A session created with `async_tools` set to `{"type": "enabled"}` behaves differently: the agent can keep working, and can answer your messages, while calls are still running.

The price is that async tools can add runtime and token cost. They also change how your client must answer tool calls, and the model has to support them. Choose at creation, since a session can't switch later.